With a client demo an hour away, a sales engineer wanted a few fast tests to show whether the team's Windows video app was basically healthy, without reading any code.

The Zoom plugin's Video SDK Windows preflight runbook in anthropics/knowledge-work-plugins lists three "Quick Probes" for a Zoom Video SDK integration. First, token issuance and the join flow succeed once end-to-end. Second, audio/video publish-subscribe operations, meaning sending streams and receiving them, complete with the expected callbacks. Third, leaving and rejoining works without leaked listener or stream state.

With a developer watching the callbacks, she can get a token and join, exchange audio and video, then leave and come back. If something fails, the runbook's fast decision tree follows directly after the probes and connects symptoms such as an immediate join failure or stuck media state to likely causes.